**Worked example: reading a Create Plugin response**

An administrator of a Claude Enterprise organization uploads a Plugin through the Plugins API, using an Admin API key with the `write:plugins` scope. Claude Platform (Claude Console) organizations and organizations with HIPAA readiness enabled cannot use this API. The call to `POST /v1/organizations/plugins` returns a Plugin object, shown here in part:

```json
{
  "id": "plugin_01JyHfbRkZvD1gW7oTqXc3Ne",
  "content_scan": {
    "assessment": "warn",
    "reason": "credential_exposure",
    "status": "completed"
  },
  "created_by": {
    "email_address": "user@example.com",
    "type": "user_actor",
    "user_id": "user_01WxYzAbCdEfGhJkMnPqRsTu"
  },
  "description": "Reviews pull requests against your team's conventions.",
  "display_name": "Code Review Helper",
  "latest_version_id": "pluginver_01KaZmQpRsTuVwXyZ2b4c6d8",
  "manifest_version": "1.2.0"
}
```

The scan's `status` is `completed`, so it ran to the end. The other possibilities are `processing`, while a scan runs, and `errored`, when it could not run.

`created_by` has the `user_actor` shape here: an organization member with a `user_id`. The `email_address` may be null, for instance after the person stops being a member. The alternative shape, `api_actor`, identifies an Admin API key by `api_key_id`, in the form the Compliance API activity feed uses for it. With no recorded creator, the whole field is null.

Ownership is reported separately, in `owner`. Its `type` is `organization` for a Plugin in an organization-owned plugin marketplace, or `user`, with a `user_id`, for one in a member's personal marketplace.

"Code Review Helper", the description and `1.2.0` all belong to the served version, and any of the three can be null. `manifest_version` is that version's manifest `version`, normalized for display.

The served version, the one claude.ai gives to members, is named by `served_version_id`, while `latest_version_id` names the newest. The two IDs differ whenever the newest version is not being served, as happens while a version saved in claude.ai waits for its content scan.